**What goes into the revenue quality score in Anthropic's unit-economics skill?**

Six factors, each scored from 1 to 5, plus an overall score. The unit-economics skill in the private-equity plugin of the anthropics/financial-services repository lists the factors as recurring percentage, net retention, customer concentration, cohort stability, growth durability and margin profile. The assessment is a table with a Factor column, a Score (1-5) column and a Notes column, and the Overall row comes last. Scoring is Step 4 of the skill's workflow, where Claude synthesizes a revenue quality assessment after computing the core metrics and benchmarking them.